**Q: Am I right that the claude-for-legal /demand-intake skill doesn't treat the settlement label on a letter as enough to protect it?**

Yes. According to the /demand-intake skill in the litigation-legal plugin, protection for settlement communications attaches from conduct and context, not merely from labeling. It calls the settlement-communication marker "a belt-and-suspenders choice."

If the intake concludes that a demand letter should be protected, the draft does two things. It includes the settlement-communication marker, and it is structured so that the substance of the letter, a discussion of compromise, supports the protected posture. The point appears in question 12 of the strategic block, which is asked for material demands or with `--full`.